"The software will be installed next month, but how do we get people to actually use it?" A learning and development lead at a regional bank put that question to her manager ahead of a Claude Cowork launch.

Claude Academy answers it in the "Train your team" part of its "Set up and govern Cowork" page, which offers four activities. The first is establishing a champion program, in which department champions drive adoption from inside each team. The second is designing an enablement program that sequences training, office hours, and self-serve resources for each cohort. The third is sharing Anthropic courses, which are self-paced. The fourth is exploring the AI Fluency behaviors, the 4 Ds of Delegation, Description, Discernment, and Diligence, so that she can coach toward fluent use. These four give her a structure for the training plan.